**Does the Console's No button count as approval?**

*Honestly, that was easier than I feared. I selected EFS in the Claude Console, said No when it asked about end users, and a profile exists now. Since Anthropic's own Console produced it, it's already approved, isn't it?*

No, approval comes separately. For an application on Claude Platform with no approved user profile, answering **No** to the Console's end-user question with Enterprise Frontier Safeguards (EFS) selected creates or selects the user profile that covers your whole application. You still wait for Anthropic's approval of that profile.

While you wait, copy the profile's ID from the Console's **User profiles** page. To follow up on the approval, ask your Anthropic account team, or the Anthropic sales team if you have no account team.